A sales manager needs to email a PowerPoint file to a distributor, and she doubts that the distributor's computer has her company's distinctive typeface. In the past she retyped slides in a plainer font before sending them.

Her deck was made in Claude Slides, where decks are built in a conversation with Claude, and Download lists two PowerPoint options. One is "PowerPoint, current fonts". The other is "PowerPoint, basic fonts", which replaces the deck's fonts with ones every computer has. For the distributor she chooses "PowerPoint, basic fonts", and the swap happens without any retyping, at the cost of her brand typeface in that copy. For a colleague whose laptop has the company fonts installed, she picks "PowerPoint, current fonts".